The data team's channels already let Claude use an AWS role, and now the marketing team wants the same access. Their admin, Yusuf, tries to connect the role a second time and is told "This role is already connected in the bundle" followed by the bundle's name.

In Claude Tag's **Federated agent access**, an AWS role or token endpoint can be connected in only one bundle. To reach more channels, Yusuf applies the existing bundle in more places instead of connecting the role again.

If the role should belong to a different bundle altogether, he moves it: delete the connection from its current bundle, then connect it again from its own dialog and pick the new bundle. Moving a token endpoint works differently; it follows the procedure for changing the allowed API paths or scope, choosing the new bundle there.